**Our Claude apps gateway policy blocks the official plugin marketplace, yet brand-new hires end up with it registered in Claude Code. Why would the policy miss them?**

It's a timing problem. Claude Code registers `claude-plugins-official` the first time a developer starts an interactive terminal session, and that can happen before the developer signs in to the gateway. At that point no gateway policy has arrived on the machine, so a block that lives only in the policy can't apply. Put the setting in two places: client-side managed settings, which cover that first start, and the gateway policy's `cli` or `code` block. The setting can be a `strictKnownMarketplaces` allowlist omitting the marketplace, a `blockedMarketplaces` entry naming it, or `CLAUDE_CODE_DISABLE_OFFICIAL_MARKETPLACE_AUTOINSTALL` set to `"1"` in the managed `env` block.